Having written code that pulls Zoom meeting statistics, Felipe is now asked by his university's outreach office to do the same for its public online lectures. He wonders how much he must redesign.

Very little of the path layout changes, because the Zoom Accounts API's Dashboards endpoints for webinars follow the same structure as those for meetings. The Accounts reference in the Zoom plugin, a partner-built Claude plugin in anthropics/knowledge-work-plugins, lists them:

```
GET /metrics/webinars
GET /metrics/webinars/{webinarId}
GET /metrics/webinars/{webinarId}/participants
GET /metrics/webinars/{webinarId}/participants/qos
GET /metrics/webinars/{webinarId}/participants/{participantId}/qos
GET /metrics/webinars/{webinarId}/participants/satisfaction
GET /metrics/webinars/{webinarId}/participants/sharing
```

`webinars` replaces `meetings` and `{webinarId}` replaces `{meetingId}`. The `/satisfaction` path gets post-webinar feedback under operation `participantWebinarFeedback`, the `qos` paths return participant QoS (quality of service), and `/sharing` gets sharing/recording details.